Port 8400 on `127.0.0.1` is where a self-hosted Claude Managed Agents server listens until an operator picks a different address. To move it, edit the YAML settings file (`compose.config.yaml` under Docker Compose, or the Helm chart's `server.config` value on Kubernetes), then restart the servers and confirm that they came up. The key to change is `server.addr`, and its environment variable is `CMA_SERVER__ADDR`.